**Aren't Skills an Opus-only feature?**

*Someone told me that I'd need one of the Opus models to use Skills, and we run `claude-sonnet-4-6`. Do I have to switch?*

No switch is needed. Agent Skills, the packages of instructions, metadata and optional resources that Claude loads when they are relevant, are available on every Claude model. That includes `claude-sonnet-4-6`, along with models such as `claude-sonnet-5-6`, `claude-haiku-5-5`, `claude-opus-5-6` and `claude-fable-5-2`. The thing to check is your platform. The Claude API, Claude Platform on AWS and Claude Models on Google Cloud (Anthropic managed) offer Skills through the Messages API and Managed Agents for all models. Microsoft Foundry offers them through the Messages API, and only on deployments hosted on Anthropic.